Hugo teaches a coding workshop and hands out a zipped starter project. It lists its tool servers in `.mcp.json` and approves them in its own settings, so he expected students to get straight to work. A student unzips it into a course folder she trusted earlier, starts `claude` in the terminal, and is asked whether to connect each server.

Claude Code is behaving as designed. The student is outside a git repository, in a subfolder of the folder she trusted, so only the parent is trusted. In that situation, an interactive terminal session asks before connecting the MCP servers in the project's `.mcp.json`, and approvals the project grants in its own settings don't count. Hugo should tell students to expect the question and answer it themselves. Reading the `.mcp.json` file first shows them which servers they're being asked about.